Two designs both bring an inexpensive model into a Claude-powered app. In one, the inexpensive model takes over the job and the strong model no longer performs it. In the other, the strong model keeps leading and the inexpensive model assists. Only the first saves money. An eval-driven cost-reduction search calls the first design substitution and the second addition, and it holds that cheap tokens pay by substitution and never by addition.